**Worked example: preparing a database connection for a Claude Code subagent**

A subagent in Claude Code is a specialized assistant that works in its own context window. Suppose a project has one named `db-agent`, and a connection script should run whenever it starts. Hooks in `settings.json` can respond to subagent lifecycle events in the main session, and two events matter here:

| Event | Matcher input | When it fires |
| :- | :- | :- |
| `SubagentStart` | Agent type name | When a subagent begins execution |
| `SubagentStop` | Agent type name | When a subagent completes |

```json
{
  "hooks": {
    "SubagentStart": [
      {
        "matcher": "db-agent",
        "hooks": [
          { "type": "command", "command": "./scripts/setup-db-connection.sh" }
        ]
      }
    ],
    "SubagentStop": [
      {
        "hooks": [
          { "type": "command", "command": "./scripts/cleanup-db-connection.sh" }
        ]
      }
    ]
  }
}
```

The first entry has a matcher, the value that targets an agent type by name, so `setup-db-connection.sh` runs only when `db-agent` starts. The second entry has no matcher, and `cleanup-db-connection.sh` runs when subagents stop. The `web-fetch` subagent is an exception to how these hooks work.

What goes in the matcher depends on where the agent comes from. A project-level or user-level subagent is matched by the `name` in its frontmatter, which is `db-agent` above. If the same agent shipped in a plugin called `my-plugin`, the value would be the plugin-scoped identifier `my-plugin:db-agent`. The colon in that identifier causes it to be evaluated as an unanchored regular expression. To match that agent and no other, anchor it with `^` and `$`:

```json
"matcher": "^my-plugin:db-agent$"
```